A former journalist now in his first semester, Theo has never summarized a judicial opinion the way law classes expect, and he asks whether a gentler setting will just do it for him. In the Law Student Plugin from Anthropic's claude-for-legal repository, the answer is no.

```
/law-student:case-brief [case]
```

The skill gives a template in Theo's preferred format and pushes back on what he writes. It does not brief the case for him. This holds in both learning styles, drill-me and explain-to-me, so switching modes changes nothing on this point. One kind of help remains available: if Theo pastes the case text, the skill can extract the court's own language into the template's slots. The plugin's README treats that as permitted within its approach, calling it "pointing at the source, not writing for you."